The billing vendor for Hamid's support team opened a second server address. He sends an update adding the new host to the stored login that Claude uses from Slack, leaves the key out because it hasn't changed, and gets `credential_auth_required`.

In the Claude Tag API (beta, Claude Enterprise plans), a credential belongs to a bundle and lets Claude call a service without seeing the secret. This error means the request must send the secret too. An update needs it when it adds a host or changes a setting in `auth`.

Hamid repeats his `POST` to `/bundles/{bundle_id}/credentials/{id}`, under `https://api.anthropic.com/v1/organizations/claude_tag`, with the secret included alongside his change:

```json
"auth": {
  "type": "bearer",
  "headers": [
    {"name": "Authorization", "value": "Bearer $BILLING_API_KEY"}
  ]
}
```

He substitutes the real key for the variable. For a `bearer` credential he sends every header it needs, because the new list replaces the old one.